**Is there any training from Anthropic on getting people and AI agents to work together, not just one person chatting with Claude?**

Yes. Claude Academy has a collection called "Building effective human-agent teams." It covers three things. First, it teaches how people and AI agents work together as one team. Second, it shares insights from companies that are already working this way, including Anthropic's own teams and Slack. Third, it shows how to get started, either with Claude Tag or by building your own agent. The collection is at https://academy.claude.com/collections/human-agent-teams.